The `repo` parameter of a Claude Code `claude-cli://` deep link takes a repository slug and starts the session in that repository:

```text
claude-cli://open?repo=acme/payments&q=review%20open%20PRs
```

It resolves only to clones that Claude Code has already seen on the machine. Otherwise the session opens in your home directory. Running `claude` once inside the clone makes Claude Code record its path. Alternatively, change the link to use the `cwd` parameter with an absolute path.